**Giving a Bedrock agent a codebase to work on**

Say you want an agent to work on a project's source files using the Claude Managed Agents beta on Amazon Bedrock. Attaching a GitHub repository resource isn't possible, since that feature is not available there. Place the files in the sandbox, or in an Amazon S3 bucket when the session runs on AgentCore Runtime, and name those files and folders in the new session. This approach takes the place of the Files API, which Claude Managed Agents doesn't have on Amazon Bedrock.